Cloud sessions in Claude Code, which run on cloud infrastructure using code from your GitHub repositories, are a good fit for background work on a bug backlog. You assign Claude several issues from the backlog and let them run in parallel. Every task moves forward independently in its own isolated environment, so several fixes advance at once and you don't have to monitor them one by one.